**Incident write-up: a rejected order cancellation executed in a PHP Claude agent**

*Background.* In this example, a shop assistant used the tool runner (beta) of the Claude API's PHP SDK. A staff member had to approve each `cancel_order` call. To deny one, the code took over from the runner's loop, meaning that it supplied messages for that turn itself.

*What happened.* A reviewer rejected a cancellation, and the order was cancelled regardless. The denial branch pushed only the assistant turn:

```php
$runner->pushMessages(['role' => 'assistant', 'content' => $message->content]);
```

*Cause.* PHP's runner skips the tool functions only when the push includes a `tool_result` for each call. With the assistant turn alone, the tools still run. TypeScript's `runner.pushMessages` carries the identical condition: a user message with a `tool_result` for every call must follow the assistant message.

*Immediate fix.* `$toolResults` now holds one result per call.

```php
$runner->pushMessages(
    ['role' => 'assistant', 'content' => $message->content],
    ['role' => 'user', 'content' => $toolResults]
);
```

*Follow-up.* Human-in-the-loop approval is one of the cases for which a manual loop is recommended over the runner, along with custom logging and conditional execution. Intercepting errors or modifying results would not have justified the change, because the runner handles both. The team's manual loop follows these rules:

1. Keep going while `stop_reason` is `tool_use` or `pause_turn`, and also on `compaction` if `pause_after_compaction` is set.
2. Execute tools, and therefore ask for approval, only at `tool_use`.
3. Append the complete `response.content` of those turns so that `tool_use` blocks are preserved.
4. Put the matching `tool_use_id` on every `tool_result`.